The claim made by a `/claude-api hillclimb` final report rests on the test split, the eval cases held out while a Claude-powered app is tuned. Its parts are the test score at baseline, the test score at the winning round, a confidence interval on each, and the delta between the two. Improvement on the train split, the cases read during tuning, is supporting detail. A run that used no split reports the whole-set delta instead and labels it directional.